The Bird plugin in the Claude marketplace lets Claude acquire telephone endpoints in conversation, according to Bird's listing. For texting, Claude buys a phone number, gets it verified and registers the 10DLC campaign, the registration that stands behind the number. For calls, it sets up a SIP trunk, the connection Bird places calls on, and proves the caller ID with a real verification call. Bird sums this up as "Addresses, numbers, trunks, and the compliance behind them — acquired in conversation."